Ingrid maintains automations for a bicycle rental business. The vendor's web app now and then renames a button or shuffles a menu, and she wants a sensible starting setting for how closely Claude should follow the staff's recorded tasks.

Anthropic recommends the Adaptive playback mode as the best default for most use cases. It appears in "Best practices for computer and browser use with Claude" (May 13, 2026) as one of three strictness levels, beside Strict and Goal-oriented, for replaying a recorded demonstration. In Adaptive mode Claude is told to use the demonstration as a guide but adapt to UI changes. According to Anthropic, it handles minor layout shifts, updated button labels and reorganized menus gracefully.

Ingrid sets the mode through a strictness parameter that her code includes in the context prompt sent with the recording. Anthropic's recommendations here apply to Opus 4.6, Sonnet 4.6, Haiku 4.5 and Opus 4.7.